**How much headroom should I leave between a session's cap and the amount I really can't exceed?**

Leave room for the work that finishes after the cap is crossed. In Claude Managed Agents (beta), a session budget bounds new work and isn't an exact stopping point. Model spend past the cap is at most the cost of one model request for each thread, so a session with four active threads can overshoot by up to four requests. The tool calls in those responses still run too, and their web searches ($10 USD per 1,000) and running time ($0.08 USD per hour) add to list cost, the total at public list rates that the budget tracks. Set `max_list_cost` below your true ceiling by at least that margin.